Writers at a game studio ask Claude continuity questions against a 100,000-token lore bible. One writer sends a 50-token question, and the developer checking the logs sees an input count of 50 and wonders whether the lore was sent at all.

It was sent, and prompt caching on the Claude API served it from an existing cache entry. The lore sits before the cache breakpoint and the question sits after it, with nothing new being cached. The response's `usage` then reports:

* `cache_read_input_tokens`: 100,000
* `cache_creation_input_tokens`: 0
* `input_tokens`: 50

The `input_tokens` field counts only tokens after the last breakpoint, which is why it matches the question alone. Adding the three fields gives the amount actually handled: 100,000 + 0 + 50 = 100,050 input tokens processed in total.